**Worked example: a failed Zoom auth-code exchange**

A developer is building a Zoom app with User OAuth, the flow for acting on behalf of users. The redirect callback arrives with a `code`, the token exchange fails, and she works through the OAuth runbook in the partner-built Zoom plugin for Claude.

She starts with the callback. The runbook says that user OAuth flows should always generate and verify the `state` parameter, expire it quickly and consume it once. Had the callback carried a `code` with a missing or invalid `state`, she would have rejected it and restarted auth. Her `state` is valid, so she runs the exchange by hand:

```bash
curl -X POST "https://zoom.us/oauth/token" \
  -H "Authorization: Basic $(printf '%s:%s' "$ZOOM_CLIENT_ID" "$ZOOM_CLIENT_SECRET" | base64)" \
  -H "Content-Type: application/x-www-form-urlencoded" \
  -d "grant_type=authorization_code&code=$ZOOM_AUTH_CODE&redirect_uri=$ZOOM_REDIRECT_URI"
```

This POST uses Basic auth built from the base64-encoded client ID and secret, with a form-urlencoded body that carries the grant type, the code and the redirect URI.

The result is error 4709, which the runbook decodes as a redirect mismatch. The `redirect_uri` in the exchange must exactly match the Marketplace configuration in scheme, host, path and trailing slash. She finds that the Marketplace entry ends in a slash and `$ZOOM_REDIRECT_URI` does not, and she corrects the variable.

Other results would have sent her elsewhere. Error 4702 or 4704 means invalid client, caused by the wrong client credentials or the wrong app. Error 4733 or 4734 means that the auth code is expired or invalid and the consent flow must be restarted. Missing scopes call for adding them and re-authorizing.